**First call to expect in a memory integration test**

*Mocking my handler for the Claude memory tool. What request arrives first?*

Plan for a look at the memory directory. With the memory tool enabled, which is possible on all Claude 4 and later models such as `claude-opus-5-6`, Claude checks that directory automatically before starting a task. In Anthropic's documented example, the check is this `tool_use` block:

```json
{
  "type": "tool_use",
  "id": "toolu_01C4D5E6F7G8H9I0J1K2L3M4",
  "name": "memory",
  "input": {
    "command": "view",
    "path": "/memories"
  }
}
```

The `name` is `memory`, the `command` is `view`, and the `path` is the top-level `/memories` directory. Have your mock return a directory listing in a `tool_result` block so that Claude can continue with the task.